**Reusing one retrieval pattern in your own managed agent**

You can take a single MongoDB search pattern for a Claude Managed Agent without adopting a whole fraud-review application. Because each pattern is expressed as an ordinary list of aggregation stages, it can run against another collection and sit behind another agent's tools. Those lists come from the four Python builder functions in the Claude Cookbook's MongoDB Atlas recipe, which cover vector, full-text, hybrid and graph retrieval under names such as `build_lexical_pipeline` and `build_graph_pipeline`. They are the very functions that the recipe's own fraud-review agent invokes from its custom tools.